**Step 2 of a prompt eval: create an evaluation dataset**

An evaluation dataset holds the sample inputs that get merged into the prompt being tested, and creating it is step 2 of a typical prompt evaluation (eval) workflow for Claude. Its contents follow from the prompt's inputs. When the only input is the user's question, the dataset is a collection of different questions, for example:

- What's 2+2?
- How do I make oatmeal?
- How far away is the Moon?